How you launch the process decides what a locally running server can touch: your files, your environment variables and the network. People sometimes assume that a protocol sets these limits, but for a local Model Context Protocol (MCP) server it does not. The server is an ordinary process under your user account, so its access follows from the way it is run and lies outside anything MCP itself controls.